Ingrid administers her university lab's Claude Console organization. She wants to manage members from a Python script on her laptop and would rather sign in through a browser than paste a secret key into a file.

The Admin API accepts an OAuth token with the `org:admin` scope, which only organization admins can create. Ingrid gets one with the `ant` CLI:

```
ant auth login --profile admin --scope org:admin
```

The command opens a browser, asks her to pick the organization, and stores a refreshable token under `~/.config/anthropic/`. The Anthropic Python SDK (`anthropic>=1.1.0` for `client.beta.organization`) loads that token when she builds the client with the matching profile:

```python
import anthropic

client = anthropic.Anthropic(profile="admin")
```

The `profile` value is whatever name she passed to `--profile`. Had she logged in under a different name, she would pass that name to the constructor.